`n_top_genes`, the number of highly variable genes kept before training totalVI, is the setting to reduce after a memory error, according to the troubleshooting table in the scvi-tools skill's totalVI reference in Anthropic's Bio-Research plugin. The table names too many genes as the cause. It also covers poor protein clustering in CITE-seq data that has few proteins, and there it proposes no change, calling the outcome "Normal - totalVI uses RNA for structure".